MCP tunnels, Claude Platform's research preview for connecting private Model Context Protocol (MCP) servers to a workspace, are provided "as-is". Anthropic commits to no uptime, support or continuity for them and may modify or discontinue them at any time. They also depend on Cloudflare, a third-party network provider, and Cloudflare makes no availability commitment for the underlying transport.